Gwen, the provider-contracting agent that health insurer Curative built on Claude, gained a fax tool, and Curative reported that the addition more than doubled Gwen's win rate. Many providers now print the fax, write on it by hand and fax it back. CTO Isaac Turner described the change as "meeting people where they are," and added: "Yes, they have email, but really they're comfortable in fax." Curative lists this among its lessons under the advice to meet people on their channel.